**Closing a file or connector pane from the keyboard**

Someone working in a chat or a Cowork task on a third-party (3P) deployment of Claude Desktop can dismiss a side pane without the mouse, provided focus is inside that pane, and focus then goes back to the element that opened it. If a reply from Claude is in progress, stopping it from inside a pane takes two presses, because the first only shuts the pane. The key is Escape, and v4.4212.0 added this behavior on 2026-10-29.